`jq` and `curl` together form a shell keep-alive for Claude's prompt cache, replaying the body saved in `last_request.json`:

```bash
jq '.max_tokens = 0 | del(.stream)' last_request.json | \
  curl https://api.anthropic.com/v1/messages \
    -H "x-api-key: $ANTHROPIC_API_KEY" \
    -H "anthropic-version: 2026-10-21" \
    -H "content-type: application/json" \
    --data-binary @-
```

The filter sets `max_tokens` to 0 and deletes `stream`, since a `max_tokens: 0` request cannot stream. The headers have to match those of the original request, so add the `anthropic-beta` header if the original sent one.